**Reviewing a pull request that adds Anthropic's example provisioning policy for Claude Platform on AWS. The `"Resource": "*"` worries me. What does it really allow?**

It allows workspace management and nothing more. The example IAM policy for provisioning automation has one Allow statement covering five actions in the `aws-external-anthropic` namespace:

- `CreateWorkspace`
- `GetWorkspace`
- `ListWorkspaces`
- `UpdateWorkspace`
- `ArchiveWorkspace`

So a CI/CD role holding it can create, read, list, update and archive workspaces. The statement contains no inference permissions.

The wildcard resource is deliberate. `CreateWorkspace` and `ListWorkspaces` are scoped to the account, and naming a workspace ARN on them has no effect, so they must be granted with `Resource: "*"`. Swapping in an ARN would not grant those two actions.